**An irreversible setting in Claude's HIPAA setup**

There is no way to switch HIPAA configuration off in a Claude organization once it is on, according to Anthropic's Claude changelog. Enabling it belongs to the same flow as two other actions: reviewing and accepting the BAA, short for Business Associate Agreement, and downloading the implementation guide. An eligible admin completes all three in one pass, and together they make up the self-serve HIPAA flow.